# Which event to listen for: a Zoom Video SDK for Web decision guide

Each entry starts from something an app needs to know and names the matching event, as shown in the event-handling guide of the Zoom plugin for Claude.

**Did local video capture start, stop or fail?** Use `video-capturing-change`. The `state` field of its payload is 'Started', 'Stopped' or 'Failed'.

**Has a video changed size?** `video-dimension-change` answers this, with `width`, `height` and `type` in the payload.

**Did the browser block audio auto-play?** Listen for `auto-play-audio-failed`. The guide's handler takes no payload and calls `showAudioEnableButton()`, which gives the user a button to click to enable audio.

**Who should be highlighted as speaking?** The `active-speaker` event delivers an array sorted by volume with the loudest first. The handler confirms that the array has entries and then takes the first one:

```javascript
client.on('active-speaker', (payload) => {
  // Array sorted by volume (loudest first)
  if (payload.length > 0) {
    const activeSpeaker = payload[0];
    highlightActiveSpeaker(activeSpeaker.userId);
  }
});
```

**Was the current user forced to stop screen sharing?** `passively-stop-share` fires in that case. The reasons that the guide lists include 'PrivilegeChange' and 'AnotherShareStarted'.

**Did the share privilege change?** Subscribe to `share-privilege-change` and read the value from `payload.privilege`:

```javascript
client.on('share-privilege-change', (payload) => {
  console.log('Share privilege:', payload.privilege);
});
```